The `tool_result` user turn in a mirrored history

The `tool_result` user turn is the message that answers an assistant turn in which Claude requested a tool. The Claude API rejects a history that lacks this half of a continued tool-use turn. When an application mirrors the conversation from the Python SDK's beta tool runner, `client.beta.messages.tool_runner(...)`, in order to restart it later, both halves have to be saved: the assistant turn from `stream.get_final_message()` and the matching user turn from `runner.generate_tool_call_response()`.